Getting a whole Microsoft 365 file to Claude, and not just the text pulled out of it, became possible in Claude apps that can save files. In those apps, Claude is able to ask the Microsoft 365 connector for the full file instead of only its extracted text. Anthropic announced this in the Claude changelog under the title "Request full Microsoft 365 files."